During an outage on Zoom's side, a high-volume meeting system still holds requests to create meetings. The Zoom plugin, a partner-built Claude plugin in Anthropic's knowledge-work-plugins repository, keeps those create commands queued in its High-Volume Meeting Platform design. The mechanism that trips in this situation is a circuit breaker, which opens and so halts calls to the failing service.